"Focus on user intent, not implementation" is a principle for the Agent Skills `description` field, which agents use to decide whether to load a skill. User intent means what the user is trying to achieve. The description should state that goal and leave aside the skill's internal mechanics. This works because the agent matches the description against what the user asked for.